**Workflows written around categories, not products**

When a plugin workflow needs a chat tool, a project tracker or a knowledge base, it names that category instead of a specific product. Chat, project tracker and knowledge base are examples of such categories, and others exist as well. The productivity plugin's CONNECTORS.md, in Anthropic's knowledge-work-plugins repository on GitHub, states this as a property of plugins and gives it a name: plugins are tool-agnostic.